**First step before pulling security findings programmatically**

Before a ticketing or reporting tool can fetch the vulnerabilities that Claude Security has found, there is one preparatory step. Claude Security is a beta feature for Claude Enterprise accounts that continuously watches codebases, and its findings can be retrieved and resolved through the Claude Security API. To start using that API, go to Claude Security settings and create a personal access token there.